**After `external_storage_in_use`: get the record next**

`external_storage_in_use` is the expected result, with HTTP status 400, of the first attempt to delete the External Storage of a `draining` bucket. External Storage is Anthropic's record of a customer-owned Amazon S3 bucket used with Enterprise Frontier Safeguards (EFS, beta), and `draining` follows the last workspace detach. The next Admin API call gets the External Storage so that you can read `status.removal_started`. When it is `false`, the error's message has the instructions. When it is `true`, the removal is irreversible.